Ruby releases older than 3.1 stopped being supported by Anthropic's Ruby SDK in an alpha release dated 2025-04-08. The new floor, Ruby 3.1, was at that time the oldest Ruby version that had not reached end of life (EOL). Raising the minimum was flagged as a breaking change, and it shipped in anthropic-sdk-ruby 0.1.0-alpha.1. A project running an earlier Ruby needed to move to 3.1 or later to be on a supported version.